**Structured records of prompts, requests, errors, and tool results**

To receive a structured record for every tool result, API error, API request, and prompt in a Claude Agent SDK run, export the OpenTelemetry signal called log events. It is independent of metrics and traces, and setting `CLAUDE_CODE_ENHANCED_TELEMETRY_BETA` is unnecessary for it. After enabling telemetry with `CLAUDE_CODE_ENABLE_TELEMETRY=1`, set `OTEL_LOGS_EXPORTER` to `otlp`.

```typescript
const otelEnv = {
  CLAUDE_CODE_ENABLE_TELEMETRY: "1",
  OTEL_LOGS_EXPORTER: "otlp",
};
```